**Q: Quick check on Claude Managed Agents: can all the web tool options go on either tool? I was about to copy one block of settings onto both.**

Only the domain lists are common to both tools, so a straight copy doesn't fit. The four settings on a `configs` entry of `agent_toolset_20260401` divide like this:

| Setting | Tool |
|---|---|
| `allowed_domains` | `web_search`, `web_fetch` |
| `blocked_domains` | `web_search`, `web_fetch` |
| `max_content_tokens` | `web_fetch` only |
| `user_location` | `web_search` only |

An entry takes one of the two domain lists, never both. If you work in the Console, the agent form has allow-list and block-list controls for the web tools, but the other two settings are entered elsewhere: open the agent's **Raw** view to set `user_location` and `max_content_tokens`.